**How do I stop Claude's VS Code extension from summarizing idle chats?**

Set `idleCompaction` to `false` in `settings.json`. That setting turns off idle compaction, the feature that summarizes a conversation of 200K tokens or more after it has sat idle for about an hour, so that your next message sends the summary instead of the whole conversation if the prompt cache has expired. The Claude changelog gives this setting in its entry on idle compaction in the VS Code extension and in Claude Desktop's Code tab, where the feature covers sessions on your machine or over SSH.